**Why a Zoom path may contain `%252F`**

The string `%252FabcABC123%253D%253D` is the result of URL-encoding `/abcABC123==` twice; a single pass yields only `%2FabcABC123%3D%3D`. The Zoom REST API requires the twice-encoded form here because this value, a meeting UUID, starts with a slash. As the Zoom Plugin for Claude explains, double encoding applies to any UUID that begins with `/` or contains `//` when it is placed in a path like `/v2/past_meetings/{uuid}`, and the remaining UUIDs get one pass.